**Q: Newbie question, sorry. The On-Call Kit docs keep mentioning `STACK.md` and `ONCALL.md`. Am I supposed to write those by hand first?**

You aren't; setup generates them. Running setup for Anthropic's On-Call Kit produces `STACK.md`, `ONCALL.md`, `lessons.md`, `paging-log.md` and `alert-coverage.md` at the repository root, along with `eval/replay-results.md`.

Three of these come up constantly. `STACK.md` is the capability-to-connector map, which says which tool stands behind capabilities such as metrics or the pager. `ONCALL.md` is the standing policy, covering paging criteria, routing and severity. `lessons.md` is the living incident log, which Claude appends to and humans prune.